Amazon Bedrock, Amazon Bedrock (bedrock-runtime), Microsoft Foundry, and Claude Models on Google Cloud (Google managed) all have the OpenTelemetry tracing feature for Claude at stable status, yet none of them supports API tracing, the option configured in the Claude Console or with the Admin API. The feature is also stable on the Claude API, Claude Platform on AWS, and Claude Models on Google Cloud (Anthropic managed), and only those three support API tracing.